**Possibly a silly question: with Claude's advisor tool, is it allowed for the advisor to be the very same model as the executor? We're on Claude Fable 5.2 and have no Mythos access.**

Yes, that pairing is allowed. Run `claude-fable-5-2` as the executor and also set the advisor's `model` to `claude-fable-5-2`. A Claude Fable 5.2 executor accepts exactly two advisors: Claude Fable 5.2 itself and Claude Mythos 5.2 (`claude-mythos-5-2`). Claude Mythos 5.2 has the same capabilities as Claude Fable 5.2 but is available only to organizations verified through Anthropic's verification programs, such as the Cyber Verification Program. Without that access, using Claude Fable 5.2 in both roles is your one valid configuration.